While proofreading, a protocol editor notices that the summary at the front lists two secondary goals, but the main text lists three. She also wonders how these items relate to the study's public registry entry.

The NIH/FDA clinical trial protocol template, included with the clinical-trial-protocol skill in Anthropic's anthropics/healthcare repository, treats the mismatch as something to fix. Its Synopsis (Section 1.1) asks for the primary and secondary objectives, and says they should be the same as the objectives in the body of the protocol. The same holds for the primary endpoint and secondary endpoints. She compares the Synopsis with Section 3, Objectives and Endpoints, and asks the author to make the two agree.

The template also maps both fields to clinicaltrials.gov. Objectives align with Primary Purpose, and endpoints align with Outcome Measures.